A security engineer wants changes to the login code to need three people, or two once someone from his team has signed off. Today he tracks that in a spreadsheet. Claude Approvals can test it directly with the fact `pr/approved_by` in a condition in `.claude/approvals.yml`.

```yaml
# under rules
  - purpose: "Three people, or two once security has approved."
    paths: ["auth/**"]
    verdict: { claude: comments, seats: 3 }
    override:
      - { if: "ANY pr/approved_by = acme/security", verdict: { claude: comments, seats: 2 } }
```

`pr/approved_by` holds the accounts with write access that approved the current diff, except authors and Claude. A security teammate who is an author of the change therefore doesn't make this condition true. A bot counts only if the people list, the accounts named on the right of the condition, includes it. To ask whether anyone has approved at all, the fact also takes `= empty` and `!= empty`, written with no `ANY` or `ALL`.